**Rolling out Claude Desktop on 3P. Does advanced file analysis in Chat need anything extra on the device?**

Yes, it needs the sandbox VM bundle. Advanced file analysis is the feature that lets Claude run code against attachments in a Chat conversation in Claude Desktop on third-party (3P), and that code runs in an isolated local virtual machine (VM), so the feature can't run without the bundle.

How the bundle arrives depends on your deployment. The app downloads it from Anthropic unless you deployed the offline installer. That download happens even though Chat conversations themselves run against your configured inference provider, so account for it when you plan a rollout that doesn't use the offline installer.